**I'm re-uploading my custom Agent Skill a dozen times a day while I tune it, and pasting each new version ID into my test script is getting old. Shortcut?**

Set `version` to `"latest"`. Messages API requests then pick up the newest version of the Skill automatically, which is the recommended setup during active development. In the Python SDK, the `container` value looks like this:

```python
container = {
    "skills": [
        {
            "type": "custom",
            "skill_id": "skill_01AbCdEfGhIjKlMnOpQrStUv",
            "version": "latest",
        }
    ]
}
```

Switch it before you ship. Production should use a pinned version ID (`skver_...`), because under `"latest"` a version uploaded by anyone in the workspace immediately changes what the agent runs.